**We've got a claude.ai Project full of instructions and reference files. How do I link our Slack channel to it so Claude Tag uses it?**

You can't link them. Projects in claude.ai don't apply to Claude Tag (Claude in Slack): Claude reads neither a Project's instructions nor its knowledge in Slack, and a channel can't be pointed at a Project. What Claude does read in a channel is the custom instructions set for Slack, the workspace and the channel, the instructions of each bundle that applies there, and the `CLAUDE.md` of any repository it clones. For guidance that should hold in every session in that channel, write it as plain text in the **Channel instructions** field on the channel's page in admin settings.